Twenty minutes after submitting a large query in the background, a marketing analyst has no idea whether it is waiting, working, finished or broken.

The call that tells him is BigQuery's `jobs.get`, which the bigquery-api skill in the claude-tag-plugins repository describes as the way to poll a job's status. It takes a `location` parameter:

```
GET /projects/{p}/jobs/{jobId}?location=US
```

The response carries four things. `status.state` is one of `PENDING`, `RUNNING` or `DONE`. `status.errorResult` and the list `status.errors[]` hold error information. `statistics` holds figures about the job.

He repeats the request while the state reads `PENDING` or `RUNNING`. Once it reads `DONE`, he looks at `status.errorResult` and `status.errors[]` in the same response to see whether anything went wrong.